**"File references not working" in plugin-dev's testing guide**

The testing guide in plugin-dev's command-development skill (anthropics/claude-plugins-official) addresses broken file references in Claude Code slash commands, which load a file's contents through `@` syntax. It says to check that syntax in the command file, verify that the referenced file exists, and check that file's permissions. The paths below are the guide's placeholders.

```bash
grep '@' .claude/commands/my-command.md
ls -la /path/to/referenced/file
chmod 644 /path/to/referenced/file
```